**Decision guide: settling the inventory strategy in tres-erp-rule-suggestions**

Step 2 of tres-erp-rule-suggestions, a skill in the TRES Finance plugin for Claude Code, determines how an organization's crypto inventory is tracked. The skill calls the cost basis mode the single most important decision, because it determines the entire inventory rule architecture. Claude is told to read the mode from `org_info.txt`, a file written during data fetching.

**Which mode is set?**

- With `by_wallet` (or `cost_basis_by_internal_account: True`), inventory is tracked per wallet, and the wallet is the primary condition for inventory rules.
- With `by_asset`, inventory is tracked per asset across the entire organization. The primary condition is asset_class, and inventory rules have no wallet conditions.

**Does the chart of accounts (CoA) agree?**

The names of the inventory accounts serve as the cross-check. An account named for a wallet, such as "Wallet 21 - Digital Assets", confirms by_wallet. One named for an asset, such as "Digital Assets - Bitcoin", confirms by_asset.

**What if they conflict?**

Claude presents three options, each with the skill's own assessment:

1. Keep the current mode and use non-standard conditions. This works but is misaligned.
2. Keep the current mode and create new matching accounts. This is the standard route, and it requires CoA changes.
3. Change the cost basis strategy to match the existing CoA. This gives the cleanest alignment and needs no CoA changes.

**When does work continue?**

The step ends with "STOP HERE." Claude must confirm the inventory strategy with the user before proceeding.